**How real-time is Access Transparency? I'd like to know what lag to expect when I poll for events.**

Plan for two separate delays on Claude Platform. The first happens once: after Access Transparency turns on, recording begins within 2 hours. The second applies to every record: an `anthropic_access` event, which marks someone at Anthropic viewing your data, can reach the Compliance API Activity Feed as late as 2 business days after the access itself.

The second figure counts business days, not calendar days. A poll of the Activity Feed can therefore be missing events for recent access, and a later poll may return an event for a period that looked empty earlier.